Users of a tutoring company's whiteboard-notes tool keep reporting that it forgets who they are when opened in Zoom. Oksana, the backend engineer on call, looks for an error message and finds none.

The tool is a Zoom App, so its pages load in Zoom's embedded browser. According to the zoom-apps-sdk skill in the partner-built Zoom plugin (anthropics/knowledge-work-plugins), that embedded browser requires cookies to carry two settings: `SameSite=None` and `Secure=true`. When they are missing, the skill warns, sessions break silently, which matches the absence of any error in Oksana's case.

Her next step is to check how the server sets its session cookie and make sure both `SameSite=None` and `Secure=true` are present. The requirement covers both settings together.